**Q: Big deal, lots of names, no idea who matters. Can the Endgame plugin for Claude sort that out?**

The `stakeholder-map` skill in the Endgame plugin for Claude addresses that situation. It builds or updates a stakeholder map, meaning a layout of the people involved, and its listing in the Claude marketplace says it is meant for questions such as who is involved and who to engage. The map can be for an account, an opportunity, a renewal, an implementation, a buying committee, an executive relationship or a deal team. Because the skill updates maps as well as building them, it applies both when starting fresh on a deal and when revising an existing map.